**Re-exporting the Claude Desktop firewall allowlist**

*Q: I exported the firewall allowlist from Claude Desktop's Setup window before October 22, 2026. It's still complete, right?*

No, export it again. For third-party deployments, v3.6556.1 (2026-10-22) changed the Setup window's allowlist to include `hcaptcha.com` and `*.hcaptcha.com`, for sign-ins on Anthropic's pages (Claude Console, the admin console and Claude.ai import). It also began listing the hosts of MCP servers and plugin marketplaces that a bootstrap server or the admin console delivers.

Update checks changed in that release too. They were switched to `releases.claude.com` when `bootstrapUrl` is on `config.claude.com` and `bootstrapEnabled` is not off. This holds even with `updateViaUpdatesHost` off, so turning that key off doesn't keep update checks away from that host in this setup.